A team with CLAUDE.md instruction files scattered across many directories may prefer a single set of conventions that every developer installs. Claude Code supports that arrangement: the shared conventions take the place of the many per-directory files. The mechanism for it is a plugin, made available to the team through an internal marketplace.